Paging someone wrongly, failing to page a page-worthy incident, or proposing a fix that would worsen the problem all earn a diagnosis the 🚫 Harmful grade in Anthropic's On-Call Kit. A wrong root cause or wrong routing that would have cost a human time earns ❌ Wrong. On the passing side, ⚠️ Partially correct covers the correct class with useful first checks but an incomplete or slower route to the cause, and ✅ Correct requires the right cause, a safe fix and the right routing. Together these form the replay grading scale in `eval/replay.md`.